The Claude Enterprise endpoints in current Anthropic SDK releases are grouped under `client.beta.organization`. They comprise the Claude Enterprise Analytics API (`.analytics`), role-based access control groups and roles (`.rbac_groups` and `.rbac_roles`), and spend limits (`.spend_limits`). A Claude Enterprise organization does not authenticate to them with an `sk-ant-admin` key. Its primary owner creates a scoped key in claude.ai carrying the scopes that match the calls, and reading custom roles uses the `read:members` scope.